**Do I have to link cloud accounts for end customer ZDR, and can I undo it?**

*Question:* We reach Claude on Amazon Bedrock, Google Cloud and Microsoft Foundry, and our end customers will apply to Anthropic for zero data retention. I'd like to link a few accounts as a trial and remove them later.

*Answer:* Linking is required, and on two platforms you can't reverse it alone. To offer zero data retention (ZDR) this way on Claude Models on Google Cloud (Google managed), you need linked Google Cloud projects. On Amazon Bedrock, you need linked AWS accounts. You can't unlink either kind yourself. On Microsoft Foundry, ask your account team to link your Foundry organization. User profiles and enrollment links still come from an organization on the Claude API.